**Consolidating EFS buckets: a planning exercise with answers**

A company uses Enterprise Frontier Safeguards (EFS), the beta offering in which Claude data is written to buckets that the customer owns. It has two Anthropic organizations, North and South, both on Claude Platform. North has three workspaces, each with its own Amazon S3 bucket, and South has one. The infrastructure lead wants a simpler layout. Which ideas hold up?

**Idea 1: host all the S3 buckets in one AWS account.** This is allowed, because several Anthropic organizations can share an account.

**Idea 2: let South use one of North's buckets.** This fails. A bucket is bound to a single organization through use, and South needs a bucket and a KMS key that are its own.

**Idea 3: leave North's three buckets as they are.** Nothing forces a merge. Claude Platform and Claude Platform on AWS both support a bucket per workspace, chosen in the Claude Console.

**Idea 4: rebuild the per-workspace layout in Google Cloud Storage.** Claude Platform takes either S3 or Google Cloud Storage, whereas Claude Platform on AWS takes only S3 and Claude Models on Google Cloud (Anthropic managed) takes only Google Cloud Storage. The provider is valid here, but Anthropic caps bucket and workspace counts for it, so the account team comes first.

**Idea 5: cut Anthropic's access to a retired bucket once its contents age out.** Aging out isn't enough. Delete the bucket's storage destination if you can, and otherwise talk to the account team before removing access, retention period or not.